**We sample only a fraction of traces in our app. I figured Anthropic's server-side spans were independent, so our Console telemetry destination would still get every Claude API request. Right?**

No. Your OpenTelemetry sampler also controls how many spans the Claude API sends to the destination. The Claude SDK puts a `traceparent` header on each request, and that header includes a sampled bit. When your sampler drops a trace, the bit is off and the API emits no spans for that request.

Lowering your sampling rate therefore lowers API span volume too, and unsampled requests are missing from span-based token sums. Use the Usage and Cost API for accounting. A request with no `traceparent` at all behaves differently: it gets API spans in a new trace. API spans are in beta.